**Step 9 of supplier-quote-request: one draft per supplier**

Step 9 of the supplier-quote-request skill, part of the Claude for Manufacturing plugin, has Claude write a separate email draft for each supplier, addressed to that supplier alone. Every draft goes through the outbound check and sits inside its own delimiters:

```
=== SUPPLIER EMAIL — SENDABLE — <supplier> ===
```

The word `HELD` takes the place of `SENDABLE` when there is no address on file, no response date, an unverified revision or an undecided approval. Only emails can be marked HELD. The request-for-quote (RFQ) package itself keeps its SENDABLE delimiter.